In the Claude Code Action issue triage example, the prompt gives Claude four analysis steps for a newly opened GitHub issue. Claude is told to classify it as a bug report, feature request or question, to assess its priority on a scale of critical, high, medium or low, to suggest labels, and to look for duplicates. A final instruction covers duplicates: when the issue appears to repeat an earlier one, Claude is to comment with a mention of the original.

```text
1. Determine if it's a bug report, feature request, or question
2. Assess priority (critical, high, medium, low)
3. Suggest appropriate labels
4. Check if it duplicates existing issues
```